Connecting source control improves standups, deploy checklists and code review, where pull requests are fetched automatically. Monitoring serves incident response and brings logs and metrics into debugging. Chat helps both standups and incident response. A project tracker adds to standups, incident management adds to incident response, and CI/CD adds to deploy checklists. A knowledge base lets architecture decisions find earlier ADRs, the structured records of such decisions. This mapping of optional connectors to workflows describes the engineering plugin in Anthropic's `anthropics/knowledge-work-plugins` repository.